A developer advocate gets article drafts from Claude that are technically useful but contain emojis, the occasional remark that the author is an AI, and some embarrassing phrasing. She has been cleaning each one by hand.

That cleanup can be the second link in a two-step chain, a workflow in which a first request to Claude produces a draft and a second, focused request revises it. The revision prompt can read:

```
Revise the article provided below. Follow these steps to rewrite the article: 1. Identify any location where the text identifies the author as an AI and remove them 2. Find and remove all emojis 3. Locate any cringey writing and replace it with text that would be written by a technical writer
```

She places the draft from the first request below these instructions and sends both to Claude together.